**A billing failure that the SDK's `402` class misses**

Catching the Anthropic SDK's class for HTTP `402` (in C#, `AnthropicPaymentRequiredException`) leaves one gap in Claude Platform linked billing (beta). A streamed `/v1/messages` reply billed to a customer begins with status `200`, so a billing cutoff partway through travels in the stream. Handle the stream's `error` event separately: its `error.type` reads `billing_error`, and the specific code sits in `error.details.error_code`:

```text
linked_organization_billing_unavailable
```